A session with a thread over 512 MiB ends permanently when self-hosted Claude Managed Agents is rolled back on Kubernetes and the server falls to the 4 GiB limit in the old release's chart. Avoid this by carrying the current memory limit into the old server values file ahead of the redeploy. That limit is `6Gi` for anyone who hasn't changed it, and the key to edit is `server.resources.limits.memory`.